Nudging a whole artboard across the Claude Design canvas starts at its title: press Space to select it, then use the arrow keys. Each press shifts it by one pixel, and holding Shift raises that to 10. If you press an arrow and nothing changes position while a different layer becomes current, you may be inside the artboard. There, arrows and Shift+arrows only step between the artboard's layers, such as its text, shapes, and images, and leave every layer where it was.